Using customer-managed keys doesn't alter how a member's upload on claude.ai is screened by the organization's AI security server, and zero data retention doesn't either. The process is the same as for an organization that uses neither. The screening in question is the file check, an Inference hooks feature that is in beta for Claude Enterprise and lets the server allow or deny covered uploads.